Kicking off an agent's task and adjusting its course later both happen by sending events to the session. In Claude Managed Agents (beta), a follow-up such as "Focus on the installation steps" travels as a text block in a `content` list, the same shape that carried the first request. The event's type is `user.message`, one of the `user.*` events that start and steer a session. In Python:

```python
client.beta.sessions.events.send(
    session.id,
    events=[
        {
            "type": "user.message",
            "content": [{"type": "text", "text": "Focus on the installation steps"}],
        },
    ],
)
```